The computer use toolset for Claude Haiku 5.5 is declared with this entry in the Messages API `tools` list:

```json
{"type": "computer_toolset_20260801"}
```

It replaces the `computer_20250124` entry from Claude Haiku 4.5, and the `computer-use-2025-01-24` beta header is dropped at the same time. The request and agent-loop changes of the migration from `computer_20251124` are also required. Zoom is enabled by default in the toolset, so an environment with no zoom implementation adds:

```json
"configs": {"zoom": {"enabled": false}}
```